**Q: Quick compatibility check: which Claude Managed Agents features can share a session with async tools?**

Claude Managed Agents is in beta (header `managed-agents-2026-04-01`), and async tools work with these features, though several have extra rules:

- Permission policies and session budgets
- Subagents, advisors and workflow runs
- Defined outcomes
- MCP servers and web fetch
- Scheduled deployments
- OpenTelemetry spans

Two more are supported with a catch. Self-hosted sandboxes work, but you must update your worker first. Session webhooks work, but a call might get no webhook, so don't build logic that assumes one for every call.